**New and Inherit in the Claude Tag version setting**

**New** and **Inherit** are two values of the **Claude Tag version** setting for a Slack workspace or channel. **New** means Claude Tag runs there, and bundles, skills, and custom instructions apply. **Inherit** takes the parent's value and isn't offered on the **Slack** page. Selecting **Inherit** removes the workspace's or channel's own setting completely, which means its on-or-off state follows the parent too, not only its version.